**"Anyone with the link" and sign-in for Claude artifacts**

"Anyone with the link" is the sharing option under which most Claude artifacts open without a Claude account or sign-in. Some artifacts shared this way show part or all of their content only after the visitor signs in, and all sheets and older docs require sign-in. Other sharing options always need it: people sign in to Claude to open an artifact shared with them, and an artifact shared with everyone in an organization opens only for people signed in to that organization. Legacy artifacts have separate rules.